**How the International Rescue Committee built an offline health dashboard with Claude**

These steps follow Kristy Crabtree's description of the International Rescue Committee (IRC) pilot in Burkina Faso. Crabtree is the IRC's global lead of technology for programs.

**1. Accept what cannot be changed.** Crabtree said ministries of health vary in structure, and the indicators they track can hold steady or shift quickly with local, subnational or national leadership. The IRC cannot change all those indicators or the collection methods, even within one country. The pilot therefore asked how to change only the visualization, as one variable in the process.

**2. Define the user.** The IRC tested whether it could make a custom visualization template that a measurement specialist with no coding or engineering experience could apply and modify at facility level.

**3. Gather indicators.** The Burkina Faso team was asked to come up with the indicators it commonly tracks.

**4. Build the template in chat.** The template became an HTML dashboard, made in the Claude chat. "We didn't even need Claude Code," Crabtree said. Anthropic's customer story cites 20 minutes to create HTML dashboards in Claude.

**5. Send the file.** The HTML file is light enough to send to a facility manager. An internet-dependent dashboard was not possible, Crabtree said, because many of these settings lack connectivity.

**6. Load local data.** The facility manager drags and drops the facility's Excel file into the dashboard, with no connectivity needed.

**7. Revise in natural language.** With the base HTML file in place, Crabtree said, making changes is a quick process done with natural language.